**Scanning a long event history to see whether knitting charts are ready**

A knitting-pattern app has an agent on a self-hosted Claude Managed Agents server draw stitch charts. To learn whether a turn's charts are stored, the developer fetches every event in the session and searches the list.

A narrower request does the job. After the turn ends, list the session's events with these settings:

- **Types:** `user.tool_result` and `session.files_synced`
- **Order:** `order="desc"`
- **Size:** `limit=1`
- **Betas:** `managed-agents-2026-04-01` and `self-hosted-files-2026-12-09`

One event comes back. Repeat the request until it is `session.files_synced`, which the server sends when it finishes copying a turn's outputs, instead of the last tool result.

The loop also needs a time limit, such as 5 minutes, because a turn that changed no outputs produces no such event. File events are in preview and subject to change.